**Paths that get a Claude Code marketplace ignored**

Three path conditions stop Claude Code from loading a marketplace, the catalog it installs plugins from: a network-drive location, a `.` or `..` segment, or a path Claude Code couldn't check. They apply both to the marketplace's own directory and to the local folder or file it was added from. Re-adding from a copy stored on the local computer is required for a folder- or file-based marketplace. The exception is a network-drive folder declared under `extraKnownMarketplaces` in user or managed settings. Claude Code reports these cases as `is added but ignored`.